Quick replies to simple queries, no thinking on steps that gain nothing from it, and more thinking when the context calls for it: the model makes this choice itself, step by step. Anthropic calls the mechanism adaptive thinking, and says that over an agentic run it can add up to faster responses. It takes the place of Extended Thinking with a fixed budget, which is unsupported in Claude Opus 4.7. In April 2026, Anthropic reported a meaningful improvement to adaptive thinking in Opus 4.7, in particular a reduced tendency to overthink.